An agency keeps each client's website in its own subfolder with its own long `AGENTS.md`. Jonas starts Claude Code at the top of the repository and wonders when a subfolder's rules reach the model, and whether a large file is skipped.

The built-in agents-md mod delivers them when the `Read` tool reads a file under the session's project root, in the modes `claude-md-or-agents-md` and `claude-md-and-agents-md`. Its hook walks only the directories strictly between the root and the read file, calling `$.fs.ancestors` with `below: root`. The engine walks only those directories for a nested `CLAUDE.md`, and the mod matches it rather than climbing to the filesystem root again.

The `AGENTS.md` files found there are attached as `context` after the tool result, whatever their size. Each is framed `Contents of <path>:`, byte for byte as the engine frames a nested `CLAUDE.md`.